**Q: I run a machine shop and I'm trying out Anthropic's claude-for-manufacturing plugin. I'm assuming I'll have to attach our floor plan again whenever I start a fresh task and ask for the production report. Is that how it goes?**

No, you provide it once. The plugin's floor layout contract, which defines how a plant's layout is stored, exists so that a plant manager gives Claude the floor plan a single time. After that, every later report from the `daily-production-report` skill, in any new task, draws each machine's figures where that machine sits, with no re-upload. This works because the layout is saved inside the plant profile, which travels on the plant setup page that every skill in the plugin brings in.